Two senior engineers at a travel startup have argued for three weeks over which of two checkout designs to build. Their manager, Mei, has a dozen unresolved questions like this one and wants a way to clear most of them without endless meetings.

Will Larson, CTO at Imprint, covers this in his on-demand claude.com webinar "How to Roadmap with Decisions Rather Than Dates." One topic is eliminating most open decisions through rapid prototyping and feature flagging. The final topic is what to do when that is not enough: escalate quickly where the webinar's other tools don't suffice. Those tools are AI discovery to reduce handoffs, clear automatable interfaces to minimize approval gates, and prototyping with feature flags. The talk is part of the Guest Lecture: Leadership in Engineering series, where views are the speakers' own, not Anthropic's.